**Is there a separate console for connecting cloud accounts, or is it the same place where we applied for Anthropic's programs?**

It's the same place. The Verification Portal is where organizations request Anthropic's programs, such as the Cyber Verification Program, and the usual route to a linked cloud account starts there too. You enter the ID of the AWS account, Google Cloud project, or Azure subscription. An admin of that account then runs a short setup in your cloud, and the portal checks the result.

Two situations follow another route. For Enterprise Frontier Safeguards or zero data retention on Amazon Bedrock, the link starts from AWS. If your own customers use Claude through your product on Claude in Microsoft Foundry, your Anthropic account team links your Foundry organization.